**Q: I administer Claude Desktop with a third-party provider and have `builtinBrowserEnabled` on. Users say Cowork stopped asking at every step on our private sites. Why, and can I bring the prompts back?**

That came with v18.35363.2 (2026-12-04). For third-party deployments where `builtinBrowserEnabled` is on, the release changed Cowork so that Claude no longer asks at each step on a private site that the person added to Allowed sites in Settings. It applies in a task that the person attends.

To keep the prompts, set `mcpPersistentAlwaysAllowEnabled` to `false`. Weigh the side effect first: that value also ends saved approvals in Chat and Cowork, so it reaches beyond the browser prompts that you want to restore.